**I added a new scope to my Zoom App. Existing authorization should just pick it up, right? Calls are failing and I'm wondering what else to check in the In-Client OAuth setup.**

Don't assume it carries over. The Zoom Apps SDK 5-Minute Preflight Runbook, from the partner-built Zoom plugin in anthropics/knowledge-work-plugins, says to confirm scopes and re-authorize after scope changes, so run the authorization again.

The runbook's In-Client OAuth check has two other parts. Make sure the app uses the correct redirect and callback handling for the Zoom Apps flow. Also validate state and PKCE handling, if your app implements it. Together with the scope confirmation, those are the three items to verify for a Zoom App's In-Client OAuth setup.